**Releasing early to find the weak spots**

Learning where a capability succeeds and where it falls short was Anthropic's stated reason for an early release, an approach it said it had already taken with Claude Cowork. It applied the same thinking to Claude's ability to control a user's computer, putting computer use in Claude Cowork and Claude Code out as a research preview.